**I posted a video a few hours ago and can't tell whether it's doing badly or it's just early. Does the vidIQ plugin for Claude only compare it with my older videos' lifetime totals?**

It uses a different baseline. The vidiq-new-upload-review component of the vidIQ plugin assesses a new YouTube upload against its channel's performance at the same publication age, meaning the same amount of time since publishing. A video a few hours old is therefore measured against how the channel performed a few hours after publication. From that assessment it recommends whether to wait, inspect packaging, or reassess. The review covers the upload's first hours or days.